**How to Install Perseus Vault**

Perseus Vault — Persistent Memory for Claude is a Claude marketplace plugin that provides memory lasting across sessions. These steps cover what to know before and during setup.

**Step 1: Check your host.** Perseus Vault is used from an MCP host, an application that connects an agent to tools over the Model Context Protocol (MCP). According to the marketplace listing, any MCP host will do. The examples it gives are Claude Desktop, Claude Code, Cursor, Hermes Agent and Perseus, and it notes that there are more.

**Step 2: Skip the infrastructure.** There is no container runtime or database server to prepare. Perseus Vault needs no Docker, no Postgres and no cloud, because it is a single Rust binary that embeds its own SQLite database. The listing describes the result as local-first with zero cloud dependencies.

**Step 3: Run the installer.** One line does the job:

```sh
curl -sSf https://raw.githubusercontent.com/Perseus-Computing-LLC/perseus-vault/main/scripts/install.sh | sh
```

The command downloads `scripts/install.sh` from the `main` branch of the Perseus-Computing-LLC/perseus-vault repository on GitHub and pipes it to `sh`.

**Step 4: Know the encryption default.** Perseus Vault has AES-256-GCM encryption at rest, which is encryption of the data as it is stored. The listing states that it is enabled by default for fresh installations, so a first-time install starts with it on. That default is stated for fresh installations specifically.